**Choosing where to look in the Zoom Video SDK for Linux**

A developer's goal decides which part of the Zoom Video SDK for Linux to use. For "I want to do X", the answer is the helper that controls X. For "I want to receive X from others", it is a subscription to a user's pipe or a delegate callback. For "I want to inject custom data", it is a virtual device placed in the session context, and this has to happen before joining. These three mappings are the navigation patterns of the Zoom plugin's singleton-hierarchy guide.